# Porting web search settings from the Messages API to Claude Managed Agents

Suppose a local-news assistant already runs on the Claude Messages API with this tool definition, and the team wants the same search behavior in Claude Managed Agents:

```json
{
  "type": "web_search_20250305",
  "name": "web_search",
  "max_uses": 5,
  "blocked_domains": ["untrustedsource.com"],
  "user_location": {
    "type": "approximate",
    "city": "San Francisco",
    "region": "California"
  }
}
```

**Step 1: sort the fields.** `type` and `name` identify the tool in a Messages API request. The three other fields are optional settings: a cap on searches, a list of domains whose results are never included, and a location for localizing results.

**Step 2: find the new home for the settings.** Web search is on by default in the Managed Agents agent toolset. Domain settings belong on that toolset's `web_search` entry.

**Step 3: carry over the domain list.** Set `blocked_domains` on the entry, or switch to `allowed_domains` to include results only from named domains. The web search tool takes one list or the other, and a request with both returns a 400 error. Write entries as bare domains with an optional path and no scheme, such as `example.com/blog`.

**Step 4: carry over the location.** The `web_search` entry also accepts `user_location`. In the definition above, the object satisfies both of the parameter's rules: `type` is `approximate`, the required value, and at least one of `city`, `region`, `country` or `timezone` is present.

**Step 5: drop what has no counterpart.** Web search in Managed Agents comes without `max_uses`, `citations` or `cache_control`, so the five-search cap does not transfer.